Having created a Claude Managed Agents session, you already hold what a terminal needs to attach to it: the ID in the create response. The same value can be copied from the Claude Console or looked up with `ant beta:sessions list`. As long as the session belongs to your workspace and your `ant` CLI is at version 1.32.0 or newer, pass that ID to `ant beta:sessions connect`, as in this example:

```bash
ant beta:sessions connect sesn_011CZkZAtmR3yMPDzynEDxu7
```